Diego Mateos, a Senior Machine Learning Engineer at Rakuten, said Claude Code changed his approach to coding. In Anthropic's case study on Rakuten he explained: "I wasn't naturally using test-driven development before, but Claude Code makes it so easy. It generates comprehensive tests instantly, then builds features that pass them." He added that it made him "a much more efficient engineer."